**Skill with Rich Resources (Claude Code plugin pattern)**

"Skill with Rich Resources" is a layout described in the component-patterns reference of the plugin-structure skill, part of the plugin-dev plugin in anthropics/claude-plugins-official. A single skill directory carries every resource type. `SKILL.md` provides the overview and explains when to use the resources. `references/` contains detailed guides that are loaded as needed, `examples/` contains copy-paste code samples, `scripts/` contains executables such as test runners, and `assets/` contains templates and configurations. The reference illustrates it with a skill at `skills/api-testing/`.